An engineering manager at a freight logistics startup is onboarding five people to a Claude project, and each asks for something different. He had planned to write an internal tutorial for all of them, but the Claude Platform documentation already lists five learning resources, each serving a separate need.

The developer who wants a running app gets Quickstarts, which are deployable applications built with the Claude API (https://github.com/anthropics/claude-quickstarts). The newcomer gets Courses, step-by-step lessons on building with Claude (https://academy.claude.com/courses). The one asking for code goes to the Claude Cookbook for replicable samples and implementations (https://platform.claude.com/cookbook). The person preparing a launch reads the use case guides, in-depth production guides for common use cases (https://platform.claude.com/docs/en/about-claude/use-case-guides/overview). The colleague lost in jargon opens the Glossary of key terms and concepts (https://platform.claude.com/docs/en/about-claude/glossary).